The head of a small web agency is deciding whether one tool could serve his copywriter, his editor and his two developers, who all work on client sites run on Agility CMS. He wants to know what jobs it covers before asking anyone to try it.

Six skills come with the Agility CMS plugin in the Claude marketplace, each aimed at a different kind of task:

- `brand-voice` writes or reviews copy against an organization's brand voice and guidelines.
- `build-frontend` builds or fixes a website front end that reads from Agility CMS.
- `build-pages` explores and changes a site's page structure.
- `content-modeling` explains, designs or changes the structure of an instance.
- `edit-content` finds, creates, updates or translates content items.
- `get-started` confirms the connected account and helps the user pick an instance.

His writers' work falls mostly under `brand-voice` and `edit-content`, and his developers' under `build-frontend` and `content-modeling`.